**Claude Desktop 19.9903.0 and search approval**

Claude Desktop 19.9903.0 is the dividing line for approval prompts on built-in web search in Claude Desktop on third-party (3P). Before that version, users were prompted to approve each search made through the bundled `websearch` server. The prompt was skipped only when the server's entry in `managedMcpServers` set `web_search` to `"allow"` in its `toolPolicy`:

```json
"toolPolicy": { "web_search": "allow" }
```